Scanning her browser's stored data after a day on Anthropic's sites, a systems administrator spots the cryptic names `__ssid` and `cai_touch`. She wants to know who put them there and why.

Both come from Anthropic. They are among four first-party cookies whose listed purpose is Security:

- `__ssid` on anthropic.com and claude.ai, lasting 13 months
- `anthropic-device-id` on claude.ai and console.anthropic.com, lasting 10 months
- `anthropic-consent-preferences` on anthropic.com, claude.ai and claude.dev, lasting 1 year
- `cai_touch` on claude.ai, lasting 1 year

First-party means that Anthropic sets them rather than an outside company. All four are Necessary cookies, which provide basic functionality of Anthropic's Services and cannot be refused. She can note them as expected entries. Anthropic's cookie tables may be updated from time to time, so the Anthropic Privacy Center is worth rechecking later.